**Q: Someone told me that blasting unconfirmed addresses can hurt even my regular customer email. Does Anthropic's outreach-composer skill agree with that?**

It does. The outreach-composer skill in Anthropic's Small Business plugin includes a sample warning for batch sends that recommends confirming inferred addresses, meaning ones that have not been verified, before sending. Its stated reason is that bounces at volume hurt the sending domain for months, and the damage extends to the business's customer mail. The sample, which uses made-up companies, reads:

```
⚠ 3 of 12 contacts are inferred, not verified: Corwin & Bay, Delta Park, Sunfield.
  Recommend confirming those addresses first — bounces at volume hurt your
  sending domain for months, including your customer mail.
```